**Reusing a browser login in a script**

Grace, a data analyst, signed in to a remote MCP server through the web MCP Inspector. Since then she has been copying the access token into a shell script on the same machine by hand.

The Inspector CLI's `--use-stored-auth` flag removes the copying:

```bash
mcp-inspector --cli --transport http --server-url https://api.example/mcp \
  --use-stored-auth --method tools/list
```

The CLI reads the stored auth for `--server-url` and injects an `Authorization: Bearer` header. When a refresh token is stored, it first runs the refresh grant, injects the fresh token, and persists the rotation. That refresh happens on every run, so concurrent runs can race if refresh tokens are single-use.

When nothing stored matches the URL, the CLI exits with code `3` (`no_stored_token`) and lists the stored server URLs, which Grace can compare with the one she passed.